A security-training platform on Claude Opus 5.6 enabled automatic retries of refused requests on other models, and three kinds of bug report followed. They match the usual troubleshooting cases for server-side fallback, a Claude API beta with the header `server-side-fallback-2026-07-01`.

Some requests never fell back. The team should confirm that `fallbacks` was sent, since the header alone does nothing. A refusal also stands when its category is excluded from server-side fallback, or when default routing has no recommended model for it.

Other responses came from an unexpected model. Under `"default"`, the refusal's category chooses the model, and Anthropic can change that routing. Naming models in a list gives the team control.

The remaining reports were errors on the `fallbacks` field. A list outside 1–3 entries, an unsupported entry key, or `"default"` under `server-side-fallback-2026-06-01` each returns a 400 error.